The network prerequisites for a Claude Enterprise MCP tunnel deployment cover the firewall, the IP allowlist and the forward proxy. The firewall must allow DNS and outbound connections on TCP 443 to the required hostnames. With an IP allowlist in place, an Owner adds the egress address of the deployment or of its forward proxy. A network that has a forward proxy needs it set up first, unless that was already done for this install or the engineer is following Add a host, which copies the first host's files.